**`ANTHROPIC_AUTH_TOKEN=""` in our env file. Is blank a credential or no credential? Java and C# Anthropic SDKs.**

No credential, on the current major versions. The C# SDK v13 treats an empty `ANTHROPIC_API_KEY` or `ANTHROPIC_AUTH_TOKEN` as unset. The Java SDK v3's `fromEnv()` does the same for an empty key or token, whether it comes from an environment variable or from the `anthropic.apiKey` or `anthropic.authToken` system property. With no credential in code, the lookup moves on to the next source in its order, which after the token is `ANTHROPIC_PROFILE`. Watch for services still on Java v2: there `fromEnv()` took the empty value and used it as the key or token.